**Loops breakdown in `/usage`**

`/usage` in Claude Code gained a Loops breakdown in version 2.1.243 (August 25, 2026). For every `/loop` task, it reported four figures: the number of runs, the total tokens, the tokens per run and the last run. The purpose was to make runaway or chatty loops easy to notice.